The user profile retrieval request in the Claude API, `GET /v1/user_profiles/{id}`, reports whether Anthropic has approved a platform's customer for Enterprise Frontier Safeguards (EFS). The `{id}` is the ID of the user profile that the platform created and marked for that customer. The answer is in the `programs.efs` field, which the C# and Go SDKs call `Programs.Efs`. A platform depends on this request because the Claude Console labels a profile **Pending** or **Rejected** and has no label for an approval.